A cloud administrator named Andre is helping three teams decide where their Claude traffic on Google Vertex should go. One team wants no tie to a single location, another runs its systems across the United States, and the third has its servers in Europe. All three write TypeScript and run different SDK versions.

The Anthropic TypeScript Vertex SDK added the matching options in separate releases:

- The global endpoint arrived in version 0.13.0 on 2025-08-05.
- The US multi-region endpoint arrived in version 0.15.0 on 2026-04-03.
- The Vertex EU region arrived in version 0.16.0 on 2026-04-10.

A team on 0.14.0 therefore has a release that followed the global endpoint but came before both the US and EU additions. Andre asks everyone to standardize on 0.16.0, the earliest version released with all three in place.